The `authorization_token` field carries a GitHub token on a Claude Managed Agents (beta) `github_repository` resource. It serves two operations: cloning the repository and pushing to it. The field is optional, and API responses do not echo its value. Java and PHP call it `authorizationToken`, while C# and Go call it `AuthorizationToken`. A Python example:

```python
{
    "type": "github_repository",
    "url": "https://github.com/org/backend",
    "authorization_token": "ghp_your_github_token",
}
```